"We're paying for all of it, so turn all of it on," the operations director tells Priya, who administers Claude Enterprise for an architecture firm. Her draft plan copies the contract's list of products into every group's row.

The contract is the wrong starting point. Under most Claude Enterprise contracts, every covered surface (a place where members use Claude, such as Claude chat, Claude Cowork or Claude Code) is available for the organization to switch on. That makes it available, but it doesn't mean each group should have it. An admin grants surfaces based on what each group needs and will use.

Priya rewrites the plan from each team's daily work, and attaches a surface to a group's Custom role only where that work calls for it. One limit applies: members on the built-in roles get every surface that is switched on organization-wide.